How many extra slots does a self-hosted Claude Managed Agents server on `store.backend: postgres` keep for subagent turns? Divide the server's turn limit by four, and use `4` if the result is smaller. A limit of 128, the default, gives 32 extra slots, a limit of 200 gives 50, and a limit of 8 gives 4. Workflow agents have their own limit, the same size as the turn limit. All of this derives from `scheduler.max_concurrent_turns` (`CMA_SCHEDULER__MAX_CONCURRENT_TURNS`), whose minimum is `1`.